A nonprofit may have Claude seats sitting unused while some staff already work in personal AI accounts that the admin can't see. Before turning to staff training or use cases, the first move is to write down the guardrails and the safe ways to use AI at work. That advice comes from the nonprofit data-handling and AI use policy tutorial on Claude Academy, which is meant for organizations just starting out or mid-rollout on a Claude Team or Enterprise plan.